Arjun manages an office in Gurugram and arranges Friday lunch for his team. Before he relies on a chat assistant for it, he wants to know whether it covers repeat orders, loyalty, wallet balance and tracking, or only the menu.

The Domino's India plugin in the Claude marketplace answers this with its tool list. It provides 15 tools:

- `browse-menu`
- `get-applicable-promos`
- `get-loyalty-menu`
- `get-product-recommendations`
- `get-recent-orders-for-reorder`
- `get-saved-addresses`
- `get-wallet-balance`
- `initialize-shopping-cart`
- `manage-auth-otp`
- `manage-loyalty-enrollment`
- `order-status`
- `place-order`
- `refresh-auth-token`
- `resolve-delivery-store`
- `track-live-order`

Each item on Arjun's list has a tool named for it, such as `get-recent-orders-for-reorder` for repeat orders and `track-live-order` for tracking. The plugin works in India only. Menu browse and store lookup may work without sign-in, while all transactional and personal-data tools require an OTP-authenticated session.